A finance controller inherits several grouping rules that a colleague submitted and left waiting, and he wants to know precisely what each would touch. In the TRES Finance plugin for Claude Code, the `tres-rollup-review` skill answers that. It computes the exact sub-transaction impact of a rollup rule, with every filter applied, using `subTransactionRollupRulePreview`. It also flags three kinds of trouble: rules with zero matches, overlap, and config problems.

The skill runs in two ways. `tres-rollup-rules`, the plugin's skill for discovering and proposing rollup rules, invokes it as a quality gate before a rule is created. It also runs standalone to review submitted or existing PENDING rollup rules, and that standalone use fits the controller's queue of waiting rules.